**Member sponsorship (SEP-2148)**

Member sponsorship under SEP-2148, the MCP Contributor Ladder created on 2026-01-15 and now Final, can take either of two forms. In the first, two existing Members or Maintainers sponsor the candidate, and the sponsors must be from different organizations. In the second, one Core Maintainer or one Lead Maintainer acts as sole sponsor. Members are the established, active contributors of the Model Context Protocol (MCP) project, and sponsorship is needed in addition to the role's contribution requirements.